A fallback version is the previous release of an Agent Skill, kept available after a newer one goes to production. It exists to make recovery fast. Should the new version fail evaluations in production, the team reverts immediately to the last known-good version. Enterprises deploying Agent Skills on Claude Platform should maintain this fallback as the basis of their rollback plan.